## `uploadRoots` requirements

`uploadRoots`, the option of `BetaNodeFilePolicy` that names the directories for browser uploads in the Anthropic TypeScript SDK's beta browser toolset (`browser_toolset_20260801`), comes with three conditions. Create each root first, because a missing root grants nothing. Any symlink in a root must be relative and must stay inside that root. Let nothing the model can reach write to the roots, because the check runs once, before the driver opens the file.

```ts
// create /task/uploads first
new BetaNodeFilePolicy({ uploadRoots: ['/task/uploads'] });
```